**Q: Which metrics first, if we're adding AI to detection and response?**

Dwell time and coverage. Anthropic's post "Preparing your security program for AI-accelerated offense" says security teams should instrument those two before anything else, and it gives two reasons. They are the metrics that AI automation has the greatest ability to move, and both matter most when exploit windows shorten. Shortening windows are the situation the post describes, since it warns that exploits can appear within hours of a patch. The advice is one of several ideas Anthropic lists for reducing incident response time.